`disableWslSessions` and `coworkEgressAllowedHosts` were the two Claude Desktop keys that undid the side effects of a computer's first device profile, as of v5.11492.0 (2026-11-12). The first profile blocked WSL sessions until `disableWslSessions` was set to `false` machine-wide. Where settings had been made in Setup, it also cut off network access for Code's shell commands on macOS and Linux until `coworkEgressAllowedHosts` was set. If the profile left the Setup settings in place, that second key belonged in Setup, since adding it to the profile would replace them.